**Rhetorical tactic simulation with Claude**

Rhetorical tactic simulation is a form of debate preparation in which Claude plays out the moves opponents use to derail arguments, such as emotional appeals, false equivalencies and moving goalposts. Claude also shows how to redirect without appearing defensive or dismissive. A person can describe an opponent's habit, such as pivoting to emotional stories, and ask Claude to practice that scenario.